# Three misconceptions about refusal fallbacks on the Claude API

A refusal fallback hands a request that one Claude model declined on policy grounds, such as a request to `claude-fable-5-2`, to another model. The server-side version is a beta controlled by the `fallbacks` request parameter. Developers tend to get three things wrong about it.

**"With a fallback configured, I will never see a refusal."** The fallback model makes its own decision and may also decline. A final response with `stop_reason: "refusal"` reports that the entire chain refused, fallback models included. It is not a sign that the setup was ignored, and the application still needs a branch for it. The `stop_details` object on such a response carries a `category` and an `explanation`.

**"Any dated fallback beta will do."** Only two values are valid, and they are not interchangeable:

| Form of `fallbacks` | Accepted beta values |
|---|---|
| Array, such as `[{"model": "claude-opus-4-8"}]` | `server-side-fallback-2026-06-01`, `server-side-fallback-2026-07-01` |
| Scalar, `"default"` | `server-side-fallback-2026-07-01` |

A `server-side-fallback-*` string other than these two produces a 400 error. Because the July value covers both forms, it suits code that may use either.

**"The parameter works wherever Claude models are hosted."** Amazon Bedrock, Vertex AI and Microsoft Foundry do not offer `fallbacks`, and Anthropic's docs do not list it for Claude Platform on AWS. Applications on those four platforms move the job into the SDK: they register `BetaRefusalFallbackMiddleware` on the client, and the fallback then happens client-side.